Sticky notes on a whiteboard are how a robotics-kit maker currently counts who worked with Claude Code each day. The firmware lead wants more than a head count: how often people open it, how much code comes out, and how its tools get used.

For an organization on the Claude Platform, the Claude Code Analytics API reports exactly those three aspects: sessions, code changes, and tool usage. The metrics are daily and broken out for each user. They include sessions, lines of code, commits, pull requests, tool acceptance, and estimated cost by model.

The API is part of the Admin API, and requests authenticate with a Console Admin API key (`sk-ant-admin01-...`). An organization admin creates that key on the Admin keys page in the Claude Console, at https://platform.claude.com/keys/admin-keys. The same key cannot call the Claude Enterprise Analytics API, which takes an Analytics API key from claude.ai.